A graduate student uploads a qPCR export, and the native parser throws an error partway through. He wonders whether the conversion is simply over.

The instrument-data-to-allotrope skill, part of Anthropic's bio-research plugin, converts instrument files to Allotrope Simple Model (ASM) format and tries the allotropy library first. If allotropy native parsing fails, the skill tells Claude to take four steps:

1. Log the error for debugging.
2. Fall back to the flexible parser.
3. Report the reduced metadata completeness to the user.
4. Suggest exporting a different format from the instrument.

The third step matters because the flexible parser produces a simplified ASM structure, with no `calculated-data-aggregate-document` for derived values and no full traceability. The student would hear that the fallback output carries less metadata, along with the suggestion to return to the instrument and export the run in another format.